**Q: Capitalization of abbreviations in new public names in anthropic-cli: what's the rule?**

In PascalCase and camelCase, an initialism must be in capitals, as in `APIKey` and `UserID`, unless it starts a camelCase name. A product name that isn't an initialism has to keep its own capitals, as in `GitLab`. REVIEW.md in anthropics/anthropic-cli, the repository for the `ant` CLI, tells reviewers to report as Important a new hand-written public name, parameter or option with a word in the wrong case. The rule leaves out a name that overrides or implements an existing one, and a name that is the same option on another client.